The setup token option for a Claude Enterprise MCP tunnel leaves the most certificate work to the setup component of the tunnel stack you deploy. That component creates the certificate authority (CA) and adds it. It also issues the server certificate and renews it. The CA key is held in the deployment under this option.